A `role: "system"` message carrying a tool change, such as a `tool_addition` block (Claude API beta `mid-conversation-tool-changes-2026-07-01`), has a placement rule: it must follow a user message, for example the turn holding `tool_result` blocks. The rule is stricter than the one for text. Directly after a paused assistant turn that ends in a server-tool result, a text-only system message is accepted, but one with a tool change returns a 400. The application has to resume the paused turn first and announce the tool change afterwards.